The finance lead at a patent-analysis startup asks an engineer what upgrading from Claude Fable 5.1 will do to the monthly bill. The product reuses one long prompt all day and also runs large overnight jobs, so several rates matter.

Claude Fable 5.2 (`claude-fable-5-2`) succeeds Claude Fable 5.1 on the Claude API at a lower price. Its rates per million tokens (MTok) are:

| Item | Claude Fable 5.2 price |
|---|---|
| Input | $8 |
| Output | $40 |
| Cache read | $0.20 (0.025x input) |
| 5-minute cache write | $10 |
| 1-hour cache write | $16 |
| Batch input / output | $4 / $20 |

The reused prompt is priced with the cache rows and the overnight jobs with the batch row. Claude Fable 5.1 charges $10 / $50, so a million input plus a million output tokens drops from $60 to $48.